`subpath` is the optional field of a `SessionKey`, the object that the Claude Agent SDK passes to a `SessionStore` adapter to address one transcript. Its value follows the layout that transcripts have on disk, for example `subagents/agent-<id>` for a subagent transcript. An adapter should treat it as an opaque key suffix and not as something to interpret. A key whose `subpath` is undefined refers to the session's main transcript.